**Q: Claude just proposed some pull requests for my `/eval-builder` test set. Do I simply accept them? And how would my teammates get the same set?**

Review them first. In Claude Code's `/eval-builder` (public beta), the test set is the list of past pull requests that `/code-review` gets tested on, and checking it is your job. For each pull request said to have introduced a bug, confirm that it really did, and confirm that the description is right. Once you're satisfied, tell Claude to save the set to this folder:

```text
.claude/code-review/eval/
```

To share the test set with your team, commit that folder.